An irrigation company's scheduling agents call a valve-control tool, and a partner firm runs the login system that issues their tokens. The operator plans to install a newer server version on Friday and wonders whether the partner needs to hear about it.

The partner should be told of any relevant changes. The setup uses workload authorization grants (WAG), a beta feature of self-hosted Claude Managed Agents. The company's server signs a short-lived JSON Web Token that identifies an agent, then trades it for an OAuth access token at the authorization server that protects the MCP server.

Before upgrading, the operator opens the new release's `CHANGELOG.md` and looks for changes to grants. The operator then passes those changes to the administrator of each authorization server that the agents use. If the agents also reach a weather tool behind a second authorization server, its administrator gets the same notice.